Staff at a sticker and poster print shop want a number on their dashboard while Claude writes alt text for the design catalog in bulk, plus a tally at the end. The developer was about to download every result just to count them.

The batch object in the Message Batches API already carries counts. In the Anthropic Python SDK, `batch.request_counts.processing` tells how many requests are still being worked on during polling. After `processing_status` becomes `"ended"`, `batch.request_counts.succeeded` and `batch.request_counts.errored` hold the totals.

```python
import time

while True:
    batch = client.messages.batches.retrieve(message_batch.id)
    if batch.processing_status == "ended":
        break
    print(f"Remaining: {batch.request_counts.processing}")
    time.sleep(60)

print(f"Succeeded: {batch.request_counts.succeeded}")
print(f"Errored: {batch.request_counts.errored}")
```

Finding which designs errored still takes a pass over `client.messages.batches.results`.